The review level and the **Review runs** setting are two controls for Code Review, Claude Code's pull request review feature. The review level determines how thorough reviews are, and the **Review runs** setting determines when they run. An Owner changes both, so a team member who wants either one adjusted asks an Owner to do it.